**Keep Claude Tag in shared channels and threads**

A Claude Tag data agent should stay in shared Slack channels, with work kept in threads instead of DMs, Anthropic's data team recommended in its August 13, 2026 article. The team gave three reasons. People reading along pick up context without anyone writing a summary for them, anyone who knows something useful can jump in and contribute, and the thread can function as a reviewable historical record.